CloudTrail is one of two AWS services that get logs from Claude in Amazon Bedrock (`bedrock-mantle`), and CloudWatch is the other. Together they are where you monitor usage of the service. For retention, Anthropic advises holding activity logs on a rolling basis of at least 30 days, which helps with understanding usage patterns and with investigating potential issues.